So that a new matter opened from an incoming demand letter starts with its basic fields already filled in, Claude is told to pass along four things from the triage: who the counterparty is, the type, `source: demand-letter` (inbound), and an initial theory with a defensive framing. This happens once the user confirms that a matter should be created. The instruction comes from the `demand-received` skill in Anthropic's claude-for-legal litigation-legal plugin, and the pre-populated handoff goes to `/matter-intake`.